**Briefing: registered patent agents and the ip-legal plugin**

*Who this concerns.* The cold-start-interview skill of the ip-legal plugin, part of Anthropic's claude-for-legal repository, opens Part 0 by asking who the day-to-day user is. Registered patent agent is one of four answers, alongside lawyer or legal professional, non-lawyer with attorney access, and non-lawyer without regular attorney access. It describes someone registered to practice before the USPTO who is not a licensed attorney. For every role, the answer shapes the work-product header on clearance memos, cease-and-desist (C&D) drafts and portfolio memos.

*The skill's account of the privilege.* According to the skill, a patent agent's client communications carry the federal patent agent-client privilege recognized in *In re Queen's University at Kingston* when the matter is "reasonably necessary and incident" to prosecuting patents before the USPTO. The privilege does not extend to work outside USPTO practice. The skill lists trademark, copyright, open source (OSS), trade secret, contracts and general advice as falling beyond it, and tells the user, "This isn't a cautious default; it's the actual scope of the privilege."

*How outputs are marked.* Patent prosecution work before the USPTO is marked as privileged. Anything outside that practice receives the label `CONFIDENTIAL — NOT PRIVILEGED`, along with a flag to bring it to a supervising attorney before relying on it.

*The additional warning.* The skill cautions that an agent doing substantive non-patent IP work is running a UPL (unauthorized practice of law) risk. Its advice is to keep such work tightly scoped to research notes for an attorney and not to deliver it as client advice.